**Reading objects back: inspection code in C#, Go, and Ruby on Claude API version `2026-10-21`**

Upgrade work tends to focus on code that builds requests, yet code that asks "what is this object?" changes too. Three SDKs show the range.

**C# v13.** A required property with only one possible value is now a `JsonElement`, and its single-member enum is gone. The check on a beta Managed Agents message event moves from an enum member to a string:

```csharp
// v12
if (message.Type.Value() == BetaManagedAgentsAgentMessageEventType.AgentMessage) { }
// v13
if (message.Type.GetString() == "agent.message") { }
```

Code that separates union variants with `TryPick*`, `Switch`, or `Match` needs no edit.

**Go v2.** One-value enum types and their constants, such as `BetaManagedAgentsTextBlockType` and `BetaManagedAgentsTextBlockTypeText`, were removed. A request simply leaves the field out, and a response is compared with the string:

```go
switch event.Type {
case "agent.message":
}
```

**Ruby v2.** Here the cause is different: `Anthropic::MessageParam` became a union of `Anthropic::UserMessageParam`, `Anthropic::AssistantMessageParam`, and `Anthropic::SystemMessageParam`. Two inspections now give a different answer without raising anything. `message.is_a?(Anthropic::MessageParam)` is `false`, and on an instance built with `.new`, `message[:role]` is `nil` and `to_h` has no `:role` key.

```ruby
# Before
typed = messages.select { _1.is_a?(Anthropic::MessageParam) }
roles = typed.map { _1[:role] }

# After
typed = messages.grep(Anthropic::MessageParam)
roles = typed.map(&:role)
```

Both replacements rely on behavior that carries over. `grep` with the union still matches, as does a `when Anthropic::MessageParam` branch in a `case`, and the `role` method still returns the role.